Sometimes the install script for an EDR (endpoint detection and response) sensor never runs because Claude Desktop, or its Windows VM service, declines it. Device management settings and the location of the package are the places to look. The failed event's reason is commonly `path_unresolvable`, `path_unreadable`, `path_bad_size`, `not_machine_managed`, `config_invalid` or `vendor_not_named`. If the app had no recent check of Anthropic's switch for the integration, the reason is `flag_state_unknown`, which fully third-party deployments never see. All of these fall under the `edr_outcome_kind` value `refused_host`.